**I want one-line logs of memory tool calls. Which input fields tell me the operation and the target?**

A call to the Claude API memory tool (`memory_20250818`) carries a `command` field in its input, naming the operation. The commands your client implements are `view`, `create`, `str_replace`, `insert`, `delete` and `rename`. For the target, the Python logging helper in the Claude Cookbook context engineering example (March 20, 2026) reads `path` and falls back to `old_path` when `path` is absent:

```python
if name == "memory":
    cmd = tool_input.get("command", "?")
    path = tool_input.get("path", tool_input.get("old_path", ""))
    return f"{cmd} {path}"
```

If neither key is present, the target is logged as an empty string, and a missing command shows as "?". The result is a short summary of command plus path for verbose output.